Each question about a group comparison maps to a view in Claude Science's gene expression viewer on a computer. For one gene's fold change and adjusted p-value, open **Genes**. To see related gene sets moving together, choose **Pathways**. To weigh the size of change and the evidence, and drag cutoffs so that different genes pass, use **Volcano**. For per-sample levels of the top genes, switch to **Heatmap**, which works only if counts were attached. All four share the same results, and a gene search keeps track of that gene across them.